**Briefing: the Anthropic and Vapi webinar on voice agents**

"Voice and Intelligence: Building the Human Interface for Customer Experience" is a webinar that can be watched on demand on claude.com. It takes the form of a conversation between two speakers. Nikhil Gupta is CTO and Co-Founder of Vapi. Marius Buleandra works on the Applied AI Team at Anthropic and is listed as a former YC founder. Their subject is what happens when real-time voice meets frontier intelligence, and which new opportunities that meeting opens for customer conversations.

The webinar's description opens with an argument in three steps. A scripted phone system handles only what its script anticipated. Most callers want something that the script did not anticipate. Voice agents that reason, the description says, "can still handle it anyway."

Two claims about the state of customer experience lead the list of what viewers will learn. The first is that voice is the highest-intent channel. The second is that CSAT, the common abbreviation for customer satisfaction, "hasn't moved in a decade." Both are the webinar page's own claims, and the session is presented as explaining why each is so.

For scale, the page gives one line with two figures: "Built on the platform behind 1 billion+ calls and 1M+ developers." The first figure counts calls and the second counts developers.